A shopper who has not signed in may still ask for saved addresses or order history, which only an account can supply. Claude Commerce Agents handles this by having the backend raise an exception that the executor subclass turns into "ask the customer to sign in"; once the shopper does sign in, a fresh session begins. In the example hosts, a demo profile id taken at session start substitutes for real sign-in. The anthropics/commerce-agents backend guide names the approach "Treat a guest as a principal", with the session flagged as a guest.